**Q: My script needs Claude Code's final answer in a fixed JSON shape. If I give it a schema, will it also check things like the `format` keyword?**

For the fixed shape, use `--json-schema`, which works in print mode only. After the agent completes its workflow, you get validated JSON output that matches your JSON Schema:

```bash
claude -p --json-schema '{"type":"object","properties":{...}}' "query"
```

The `format` keyword is the exception you asked about. Claude Code accepts it as an annotation and does no client-side validation of it, so check those values in your own script if they matter. An invalid schema makes Claude Code exit with an error.